**Q: If my StreamableHTTP MCP server has no auth, what exactly am I trying to protect?**

Three things, according to the abuse-protection reference in the `build-mcp-app` skill of Anthropic's `mcp-server-dev` plugin. The starting point is that an authless StreamableHTTP server, one that takes requests with no token, is reachable by anything on the internet. The first resource at stake is your own compute. The second is any upstream API quota that your tools consume when they call another service. The third is egress bandwidth, which matters when `callServerTool` payloads are large. The reference pairs these with defences such as tiered rate limits and caching of upstream responses.